**Worked example: following one surveillance alert**

Preparing alert queues is one of the jobs that compliance teams give Claude in Anthropic's guide "The AI investment firm", alongside reviewing expert-call transcripts, answering policy questions, taking a first pass at marketing materials, and tracking regulatory change. This example traces a single alert through the workflow that the guide describes.

1. **The flag.** The firm's surveillance system flags a message. Such systems flag trades and messages that might break a rule, and the guide notes that most flags prove to be false alarms.
2. **The reading.** Claude reads the flagged message, as it does every flagged item.
3. **The rating.** Claude rates how likely the message is to be a real problem.
4. **The draft.** Claude writes a recommendation either to close the alert or to escalate it, and it includes the reasons why.
5. **The decision.** The compliance officer makes the call, working from Claude's write-up.

A flagged trade follows the same five steps as a flagged message.

Expert-call transcripts are handled in a related way under the same use case. There the concern is material nonpublic information, abbreviated MNPI. Claude flags passages of possible MNPI in a transcript, and the compliance officer reviews what was flagged. With alerts and with transcripts alike, the guide has Claude's output go to the compliance officer.